**Streaming is on, yet nothing shows for several seconds**

*My Claude API response streams fine once it starts, but with thinking enabled there's a dead stretch at the beginning. I thought streaming meant instant output?*

Streaming doesn't guarantee that. When the model thinks before it answers, a streamed response can open with seconds of nothing to show. What streams during that thinking phase is decided by the `display` field on the thinking configuration, so that is the setting to look at.

Depending on the choice, the phase carries nothing readable, a readable summary, or short progress notes that some models write between tool calls. The accepted values and the defaults depend on the model, so check the Thinking documentation for the one you call.